A setup request (Set Up Slack Channel) aimed at a Slack group direct message gets different answers from the Claude Tag API, a beta for Claude Enterprise organizations only. If the conversation isn't set up, the result is `400`. If it's already set up and the request has no settings object, the result is `200`, as for a read. Including settings gives `400`, and so does sending settings in an update. Attaching a Claude Tag Bundle and removing the conversation also return `400`, while detaching a Bundle that a person attached is allowed.